Web search in the Claude Code CLI depends on a server-side capability that not every provider exposes. It is available with a Claude subscription, the Anthropic Console, Claude Platform on AWS, Google Cloud (Anthropic managed), and Microsoft Foundry. It is unavailable on Amazon Bedrock. On Google Cloud (Google managed), support is partial: web search is available for Opus 4, Sonnet 4, Haiku 4.5, and later models.